**Claude Haiku 5.5 and Sonnet 5.5: escalation targets**

Claude Haiku 5.5 and Claude Sonnet 5.5 both write thinking blocks (their reasoning from prior turns) that five escalation targets can read: Claude Sonnet 5.6, Claude Opus 5.5, Claude Opus 5.6, Claude Fable 5.2, and Claude Mythos 5.2. Claude Fable 5.1 and Claude Mythos 5.1 are the gap, since neither reads them. Between the pair, Sonnet 5.5 uses Haiku 5.5's blocks, but Haiku 5.5 can't use Sonnet 5.5's. Both models' blocks also work only in the producing account or a linked one.